`sampling_loop(model, messages, max_iterations=10)` shows Claude's computer use agent loop in simplified form with the Python SDK. `TOOLS` declares only the toolset. `process_tool_calls` is an application helper that runs the requested actions in order and returns their `tool_result` blocks; an empty return means the task is complete.

```python
import anthropic

client = anthropic.Anthropic()
TOOLS = [{"type": "computer_toolset_20260801"}]

def sampling_loop(model, messages, max_iterations=10):
    for _ in range(max_iterations):
        response = client.messages.create(
            model=model,
            max_tokens=4096,
            messages=messages,
            tools=TOOLS,
        )
        messages.append({"role": "assistant", "content": response.content})
        tool_results = process_tool_calls(response)
        if not tool_results:
            return messages
        messages.append({"role": "user", "content": tool_results})
    return messages
```